Six jobs are covered by skills in Ory's Claude Code plugin. Adding authentication to an app uses ory-auth-setup, and building an authenticated AI agent uses ory-build-agent. Wiring an integration into one's own application falls to ory-build-integration, while contributing one back to Ory falls to ory-contribute-integration. A sandbox template comes from ory-e2b-sandbox, and a local development stack from ory-local-dev. All six are listed under the Ory Agent Plugin in the Claude plugin marketplace.